**`s3_mount` skill entries**

`s3_mount` is a type of `skills` entry in the beta Create Agent endpoint for Claude Managed Agents on Amazon Bedrock. It mounts an S3 folder of skills read-only at `mount_path` each time the session's sandbox starts.

```json
{
  "type": "s3_mount",
  "s3_uri": "s3://my-bucket/skills/",
  "region": "us-east-1",
  "mount_path": "/mnt/skills"
}
```

If S3 folders and files are not turned on for your account, any request that names the entry fails with a 400 error; ask your AWS contact. The sandbox's execution role must be able to list and read the folder. That role is not the one in `execution_identity`.